A platform engineer at a software company wants a leaderboard of the outside tools that staff link to Claude. Teams have named the same integration in different ways, so she has started writing regular expressions to fold the spellings together.

The connector usage endpoint of the Claude Enterprise Analytics API already does this folding. It gives an adoption breakdown for connectors, and it normalizes their names across sources. `Atlassian MCP server`, `mcp-atlassian`, and `atlassian_MCP`, for example, are all reported as `atlassian`.

She can build the leaderboard on the names the endpoint returns and drop her cleanup code for those variants. A lookup table of display labels or owners should be keyed on the normalized form, such as `atlassian`, since that is the name in the response. The call needs an Analytics API key with the `read:analytics` scope.